`@anthropic-ai/sdk` version 0.119.0 or later is the TypeScript SDK requirement for calling the Claude Files API without a beta header. The Files API, which stores uploads for reuse in Messages API requests, is out of beta, so `list`, `retrieveMetadata`, `delete` and `download` are called straight on `client.files`:

```typescript
import Anthropic from "@anthropic-ai/sdk";

const client = new Anthropic();

const meta = await client.files.retrieveMetadata("file_011CNha8iCJcU1wXNR6q4V8w");
console.log(meta.filename, meta.size_bytes);
```

Nothing in this call sends `files-api-2025-04-14`, the header that older code used. Amazon Bedrock and Google Vertex AI do not offer the Files API.